**What the first Linux launch of Claude Science looks like**

The first time the Claude Science desktop app runs on Linux, a local URL appears right away, before setup has finished. The starter environments for Python and R continue to be prepared after the link is printed. This applies only where the Linux version is already present, since the standalone app has closed and can't be downloaded anymore. The command that produces this launch is:

```bash
claude-science serve
```